Set up Workload Identity Federation, instead of a sign-in with the `ant` command-line tool, when the code calling the Claude API runs in CI (continuous integration) or on a server that has an identity provider. The `ant auth login` sign-in, which opens a browser, is the recommendation for a different setting: local development.